The SDK thread helper (`client.beta.messages.thread` in Anthropic's Python and TypeScript SDKs) keeps a conversation only in memory. It manages a message thread, the beta Claude Messages API feature that lets later requests send just the new messages. The copy held by the helper lasts no longer than the process that holds it. If the conversation must outlive that process, the application has to keep its own copy of the messages.